**Building a tutoring solver on Claude Managed Agents that handles one problem per turn. Roster, dynamic workflows, or both?**

Probably neither. In Claude Managed Agents (beta), simple or single-step agents need no roster (a list of agents to delegate to) and no dynamic workflows (background runs of many agents in phases). The same holds for an agent that answers one question at a time when answering needs no fan-out.

Two cases change the answer. If the agent delegates a question's reading to copies of itself, give it a roster and write `workflows: {"type": "disabled"}`, because workflows are on by default on the `multiagent_20261001` type. If the requirement is explicitly a team of helpers or specialists, that team still gets workflows, along with a session budget.